**How to give Claude a one-turn instruction with the Python SDK**

Suppose a user asks Claude Opus 5.6 for a status update, and the application knows that this particular reply must be short. A turn-scoped system message in the Messages API delivers that constraint once and then stops sending it to the model.

1. Call `client.beta.messages.create`, since turn-scoped messages are a beta feature. They work on the same models and platforms as other mid-conversation system messages (`role: "system"` entries inside `messages`).
2. Pass the beta name `mid-conversation-system-clear-at-2026-08-21` in `betas`.
3. After the user turn, append a system message whose `clear_at` is `"next_user_message"`.

```python
client = anthropic.Anthropic()

response = client.beta.messages.create(
    model="claude-opus-5-6",
    max_tokens=4096,
    messages=[
        {
            "role": "user",
            "content": "Draft a short status update on the database migration for the team channel.",
        },
        {
            "role": "system",
            "clear_at": "next_user_message",
            "content": "The reader is on call: keep this reply under 50 words.",
        },
    ],
    betas=["mid-conversation-system-clear-at-2026-08-21"],
)

for block in response.content:
    if block.type == "text":
        print(block.text)
```

On this request no user message comes after the reminder, so the model reads it. On the next request, keep the reminder in the array and add Claude's reply followed by the new user message. The reminder is then cleared, meaning it remains in `messages` but sends no text to the model and costs zero input tokens, on that request and every one after it.

Leaving out `clear_at` gives the default, `"never"`. The 50-word limit would then reach the model at its position on every request that includes the message.